After an app update, staff at an insurance firm reported that some conversations with Claude errored out partway through. The network team had placed its own proxy in front of Microsoft Foundry, and that proxy rejected any request whose shape it didn't recognize.

The firm runs Claude Desktop on 3P, the deployment that uses a third-party inference provider. From Claude Desktop 19.39161.1, Manual mode sessions in the Claude tab ask the provider to review Claude's shell commands and the sub-agents it starts. If a proxy refuses requests that ask for this review, turns in the Claude tab can fail. The fix belongs on the proxy: it should pass each request through unchanged. Changing the app won't help, since no Claude Desktop setting turns the review off, not even `autoModeEnabled` set to `false`.